**Default value of `tool_choice`**

The `tool_choice` parameter of the Claude Messages API, which governs whether Claude calls tools, has a default that depends on the rest of the request. When tools are provided, the default is `auto`, under which Claude determines whether to call one. When no tools are provided, the default is `none`, under which Claude can't call tools. This Python request supplies tools and omits the parameter, so it runs as `auto`:

```python
client = anthropic.Anthropic()

response = client.messages.create(
    model="claude-opus-5-6",
    max_tokens=1024,
    tools=[{
        "name": "get_weather",
        "description": "Get the current weather in a given location",
        "input_schema": {
            "type": "object",
            "properties": {"location": {"type": "string"}},
            "required": ["location"],
        },
    }],
    messages=[{"role": "user", "content": "What's the weather like in San Francisco?"}],
)
```